**Evals across several Claude models: can every run be traced?**

*I want to compare `claude-sonnet-4-6`, `claude-opus-5-5` and `claude-haiku-5-5` on the same prompts and read latency and token counts from traces. Before I build the harness: will one of them turn out not to support OTel?*

All three can be traced. OpenTelemetry (OTel), the vendor-neutral standard for recording a request as a trace made of spans, is available on every Claude model, so your comparison can include whichever models you like. The platform is the thing to check. The Messages API has OpenTelemetry on all seven supported platforms, while Managed Agents is listed only on the Claude API, Claude Platform on AWS and Claude Models on Google Cloud (Anthropic managed). Span delivery is best effort, so don't treat spans as a complete record of usage.